Closing a build/evaluate/rebuild loop requires the reviewer's findings to reach the next round of building. In anthropics/cwc-long-running-agents, a `NEEDS_WORK` verdict carries specific findings, and the following builder session starts with them as its prompt. The README leaves the handling of the verdict to whoever writes the loop. To obtain a verdict, the wrapper runs the evaluator subagent (`agents/evaluator.md`) from the command line:

```bash
claude --agent evaluator -p "<review prompt>"
```